**Why an MCP server gets rejected when creating a Claude managed agent**

An MCP server that no `mcp_toolset` in `tools` points to is rejected by the Create Agent endpoint of Claude Managed Agents (beta, `POST /v1/agents`, `anthropic-beta: managed-agents-2026-04-01`). Connecting an agent to an MCP server therefore takes two pieces, a server declaration and a toolset that references it. Two more rules apply to the declarations: an agent can have 20 of them at most, and their names must be unique among themselves. The declarations go in the optional `mcp_servers` array.